A moving company's route-and-quote system is patched by Claude Opus 5.5, and a developer has started relaying stuck tasks by hand to a stronger model for a second opinion. He wonders whether automating this is worth paying for.

The automated form is an advisor pairing: an executor model does the work and consults an advisor model during the task. On Anthropic's internal agentic-coding benchmark, September 19 to 20, 2026, Claude Opus 5.5 at `high` effort with the released Claude Fable 5.1 as advisor scored 90.1% for $2.92 USD per attempt. Claude Opus 5.5 alone at `high` scored 88.4% for $1.38 USD.

Measured against Claude Opus 5.5 at its default effort, `medium` (86.6%, $0.84 USD), the pairing gained 3.5 points for about 3.5 times the money. Raising effort, the cost-for-intelligence setting, from `medium` to `high` is the cheaper step to test first.